**Surely the platform validates a bucket before letting a workspace use it? If the save works, the bucket must be writable.**

A successful save doesn't prove that. With Enterprise Frontier Safeguards (EFS, in beta), Anthropic skips the check before the save for a customer-owned Amazon S3 bucket with the status Draining (no workspace uses it now, but one did) in two situations: on Claude Platform on AWS, and when the bucket's IAM roles have fixed names. In either case the save can succeed even though Anthropic can't write to the bucket.

So once you've removed a bucket's IAM roles, leave it unselected until the roles are back. If CloudFormation created them, contact your Anthropic account team first, because redeploying the template doesn't restore access.